On a tight week for cash, a café supply distributor receives a list of items and quantities to approve. He cannot say yes or no, because nothing tells him what it will cost.

Reporting units without dollars is one of the mistakes named by the inventory-planner skill in Anthropic's small-business plugin. Its reasoning is that owners decide about cash. In the skill's own illustration, "Order 240 filters" is not a decision an owner can make, while "USD 888" is. A buy list of quantities with no cost column is its bad example.

The skill tells Claude to do three things with a buy list: put a cost on every line, subtotal every vendor, and state the total before asking the approval question.